**Q: Does our tenant have to approve the Claude Office add-in over and over, or does the Claude for Microsoft 365 Install plugin handle approval once?**

The approval is described as one-time. In the Claude for Microsoft 365 Install plugin, the `/consent` command provides Azure admin consent URLs, and the plugin's marketplace listing says they are for "one-time tenant approval for Entra SSO and Outlook Graph access." Two things are therefore covered by that tenant approval: single sign-on (SSO) through Entra, and Outlook access through Microsoft Graph. Walking through Azure admin consent is one of the plugin's main tasks, alongside generating the customized add-in manifest and writing per-user config.